**Appending both plain text and part lists to a Bedrock conversation in Python**

Tool-enabled conversations with Claude on Amazon Bedrock mix simple strings with multi-part content, such as an assistant reply holding a text part and a `toolUse` part. One Python helper per role can accept both forms by wrapping strings as `[{"text": content}]` and passing part lists through as they are. The test that separates the two cases is `isinstance(content, str)`. Below is the assistant helper, `add_assistant_message`; its counterpart `add_user_message` is the same with the role `"user"`.

```python
def add_assistant_message(messages, content):
    if isinstance(content, str):
        assistant_message = {"role": "assistant", "content": [{"text": content}]}
    else:
        assistant_message = {"role": "assistant", "content": content}
    messages.append(assistant_message)
```